# Code review: building `messages` for the Claude API's count_tokens endpoint

The change under review builds this body for `POST /v1/messages/count_tokens`, which counts a Message's tokens:

```json
{
  "model": "claude-opus-5-5",
  "messages": [
    {"role": "user", "content": "You are a patient teacher."},
    {"role": "user", "content": [{"type": "text", "text": "Hello, Claude"}]},
    {"content": "Can you explain LLMs in plain English?"}
  ]
}
```

**Missing `role`.** The third entry has only `content`. Each input message must be an object with both `role` and `content`.

**Role instruction in a user turn.** The first entry assigns Claude a role, which is the job of a system prompt. Move it to the optional top-level `system` parameter, which accepts a string or an array of TextBlockParam.

**Stacked `user` entries.** These will not stay separate turns. Claude models are trained on alternating `user` and `assistant` turns, and consecutive turns of one role are combined into one.

**Mixed `content` styles.** Both forms are valid. `content` can be a string or an array of blocks that each carry a `type`, and a string is shorthand for a single `"text"` block. The second entry therefore equals `{"role": "user", "content": "Hello, Claude"}`.

**Future tool support.** If this builder later handles client tools, which the app runs itself after the model returns a `tool_use` block with an `id`, `name`, and `input`, any returned result belongs in a subsequent `user` message as a block like `{"type": "tool_result", "tool_use_id": "toolu_01D7FLrfh4GYq7yT1ULFeyMV", "content": "259.75 USD"}`. Sending it back is optional.

**Unbounded history.** Add a guard, because a single request is limited to 100,000 messages.